**A process you can write out in code beforehand**

When a user uploads a picture of a metal part to get a 3D model, the developer already knows what should happen: Claude describes the object, Claude models it with the CadQuery library, a rendering is made, and Claude grades it. Because those steps are known and easy to code as a predefined sequence, the "Image to CAD" example app is a strong match for a workflow, the strategy of calling Claude through steps set in advance.